A small press sells a service that turns a self-published author's rambling family cookbook into clean, consistent prose from cover to cover. Its developer picked the highest setting for Claude Fable 5.1, expecting the best result, and now each job is slow and expensive.

The cause is how Claude Fable 5.1 treats long deliverables at the top effort levels. At `xhigh`, and even more at `max`, it can think for longer before replying, and it might draft much of the rewritten book in its thinking and then produce it a second time as the reply. The author waits longer and the press pays for more output tokens.

The simplest fix is to run these rewrites at `high`, the recommended starting effort. The developer should return to `xhigh` or `max` only for jobs where a comparison has measured better quality.